Each month a chief of staff asks department heads by email how much their teams are using Claude, then assembles the replies into a slide for leadership. The answers are impressions, and she cannot see trends in them. The analytics dashboard in Claude Enterprise is the surface for this kind of regular review. It shows adoption and spend trends, including spend by model, the top consumers, and where usage is climbing. With those views she can see whether an expensive model accounts for much of the spend, or which area is growing. It is one of three surfaces for reading spend. Analytics chat takes one-off questions in plain language, and the Analytics API feeds finance tooling, while the recurring review belongs on the dashboard.